Claude Code users who knew the words "routine" or "cloud schedule" saw different wording after November 25, 2026. Typing `/routines` continued to work, but version 2.1.332 dropped those two terms from permission prompts, from `/loop`'s cloud offer and from `/schedule`. The phrase that replaced them in all three places was "cloud scheduled task".